Server errors usually mean "try again", so when publishing a menu-costing add-on for Claude fails with one, a restaurant group's developer reaches for the rerun button. For this call that reflex is wrong.

In the Plugins API (Claude Enterprise organizations only), a `503` `registration_pending` from `POST /v1/organizations/plugins` reports that the plugin was created although its registration did not complete. The create request must not be resent. The next step is to take `details.plugin_id` from the error and upload the same files as a version of that plugin, using `POST /v1/organizations/plugins/{plugin_id}/versions` with the `write:plugins` scope.

Every other `5xx` leaves the outcome uncertain, because the plugin might have been created. The developer should find out whether the upload was stored before doing anything else. Automated pipelines need extra care, as the SDK can send a failed upload again by itself.